# Before and After: Rewriting a Chat Request for a Message Batch

A support team already calls Claude's Messages API from a live chat widget. It now wants to run last quarter's transcripts through the Message Batches API, which processes Messages requests asynchronously in bulk. Almost any Messages request can go into a batch, but the chat code uses four settings that would each return a validation error.

| In the live chat code | In the batched request |
| --- | --- |
| `stream: true` | Removed |
| `speed` | Removed |
| `fallbacks` | Removed |
| A warm-up call with `max_tokens: 0` | Left out of the batch |

**Streaming.** Batch results come back as a single file rather than a stream, so `stream: true` is rejected.

**Fast mode.** The `speed` parameter belongs to Fast mode, which tunes synchronous latency. That kind of latency doesn't apply to asynchronous batch processing.

**Server-side fallback.** The `fallbacks` parameter configures Server-side fallback, which doesn't apply to batches. If a transcript's request is refused, the team handles it by retrying that request.

**Cache pre-warming.** Sending `max_tokens: 0` is known as cache pre-warming. Inside a batch, each request needs `max_tokens` of at least `1`, because an ephemeral cache entry written during batch processing would likely expire before the follow-up request runs.

The chat code happens not to use the remaining unsupported items, but they fail validation in the same way: `status` on a `tool_result` block, the `wait_20261101` tool, and the beta `server_timeout_minutes` parameter. The system messages and multi-turn conversations in the transcripts can stay as they are, since both can be batched.